**Q: My script reads `org_wide_skill_sharing_enabled` to decide whether skills can be shared company-wide. Is that always the right field?**

Only when a different field is absent. In the Claude Compliance API response of `GET /v1/compliance/organizations/{organization_id}/settings`, `org_wide_skill_sharing_enabled` reports whether members can share skills with the whole organization. However, if the response includes `claude_ai_skill_publish_policy`, that setting is the one to use instead. Have your script look for `claude_ai_skill_publish_policy` first and fall back to `org_wide_skill_sharing_enabled` when it isn't there.

Don't confuse either with `skill_sharing_enabled`, despite the similar name. That boolean is about a narrower audience: it reports whether members can share skills and plugins with specific people.